An IT coordinator at a small design studio is asked whether the staff can get help with PDF files everywhere they use Claude. Some colleagues work in the desktop app, and others use Cowork. He needs to know where a particular plugin will run before he recommends it.

The plugin is PDF Tools, from the Claude marketplace. Its listing says the package "targets Claude Desktop and other local MCP hosts today." A local MCP host is an application on the user's own machine that connects to tools through MCP. The listing also states a limit: PDF Tools "does not yet include a remote Claude/Cowork connector." So the coordinator can recommend it to people on Claude Desktop or another local MCP host, and he should tell the others that the package does not yet include a remote connector for Claude or Cowork.